`/grow-pipeline`, a command in Anthropic's Small Business plugin, needs Apollo or Clay, plus HubSpot, to start. `/marketing-monday` starts with any one of PayPal, Shopify or HubSpot, and TikTok Ads adds the paid-spend layer. `/reactivate` starts with a CRM, a payments connector (PayPal, Square, or Stripe), or a storefront (Shopify or Square), while a ledger and a support desk add invoice and service history.